A technical writer is building an internal catalogue of his company's AI agents and needs to know which details he can pull for each one automatically.

In the Anthropic Terraform provider, the `anthropic_beta_agents` data source returns each Claude Managed Agents agent as an entry in `items`, and every attribute is read-only. An entry has `id`, `name`, `description` and `system` as Strings, along with `model`, `tools`, `skills`, `mcp_servers`, `multiagent` and `execution_identity` as nested attributes or attribute lists. `metadata` is a Map of String and `version` is a Number. Three attributes record times: `archived_at`, `created_at` and `updated_at`, with `created_at` and `updated_at` in RFC 3339 format.

```hcl
data "anthropic_beta_agents" "all" {}

output "catalogue" {
  value = [
    for a in data.anthropic_beta_agents.all.items : {
      name        = a.name
      description = a.description
      updated_at  = a.updated_at
    }
  ]
}
```